**Q: Explanatory Output Style plugin: what's the mechanism, and what do the explanations look like?**

The plugin, from Anthropic's `anthropics/claude-plugins-official` repository, relies on a SessionStart hook, which injects additional context into every Claude Code session. That injected context instructs Claude to give brief educational explanations both before and after writing code. Each explanation is meant to be a block with an `★ Insight` heading, set between horizontal lines and holding 2-3 key educational points:

```
`★ Insight ─────────────────────────────────────`
[2-3 key educational points]
`─────────────────────────────────────────────────`
```

The bracketed line is a placeholder for the points themselves. The plugin's README advises against installing it unless the token cost of these instructions and this output is acceptable.